The position of the refusal-fallback middleware in an Anthropic SDK client's registration order splits the other middleware (request interceptors) into two groups. When Claude declines a beta Messages request with `stop_reason: "refusal"`, this built-in middleware, if registered, sends a second request to a fallback model. Only the middleware registered after it handles that second request. Anything registered before it doesn't run on the fallback request.